**When the hook-development skill applies**

The hook-development skill in the plugin-dev toolkit for Claude Code lists in its description the requests it is meant for: "create a hook", "add a PreToolUse/PostToolUse/Stop hook", "validate tool use", "implement prompt-based hooks", "use ${CLAUDE_PLUGIN_ROOT}", "set up event-driven automation" and "block dangerous commands". It also applies when a user mentions a hook event, meaning PreToolUse, PostToolUse, Stop, SubagentStop, SessionStart, SessionEnd, UserPromptSubmit, PreCompact or Notification.